**Q: The clinical-trial-forecast style guide gives several sentence lengths. Which ones are binding?**

The hard limits are binding. In the report style guide of the clinical-trial-forecast skill (Anthropic's anthropics/life-sciences repository), they take precedence over two softer targets: 12–22 words per sentence and 18–30 words per evidence sentence. The limits are these:

- No sentence runs over 30 words.
- A section's mean sentence stays under 22 words.
- A semicolon may join two clauses, never three.
- No parenthetical aside is longer than eight words.
- A list of more than three items, such as countries, dates or trials, becomes a sub-bullet list or a table.

The guide adds that its rules against fragments never license fact-stacking: "full sentences" means short complete sentences, not long compound ones.